**Can I change a Claude Code setting without opening the menu?**

*I keep opening the config screen just to flip one thing. Is there a one-liner?*

Yes. Claude Code 2.1.181 (June 17, 2026) added a `key=value` form of the `/config` command, so any setting can be set straight from the prompt:

```
/config thinking=false
```

That syntax shipped working in interactive sessions, in print mode (`-p`) and in Remote Control. If you don't know what a setting's shorthand key is called, version 2.1.183 (June 19, 2026) added a listing of all of them:

```
/config --help
```

You need 2.1.181 or later for the assignment form and 2.1.183 or later for the help listing. Run `claude --version` to see which version you have.